**`webinarCreate`, `webinars` and the single-webinar operations**

`webinarCreate` and `webinars` are the Zoom Meetings API operation IDs for creating and listing a user's webinars, as inventoried by the Zoom plugin in Anthropic's knowledge-work-plugins repository. Both sit under a user path. Four further operations address one webinar by its ID: `webinar` reads it, `webinarUpdate` updates it, `webinarDelete` deletes it and `webinarStatus` changes its status.

```
POST   /users/{userId}/webinars      webinarCreate
GET    /users/{userId}/webinars      webinars
GET    /webinars/{webinarId}         webinar
PATCH  /webinars/{webinarId}         webinarUpdate
DELETE /webinars/{webinarId}         webinarDelete
PUT    /webinars/{webinarId}/status  webinarStatus
```